**A tool call names a file but brings no bytes and no upload support**

Suppose your MCP server advertises `upload` to Claude, and a tool call arrives that doesn't declare `upload`. Its file argument (the argument that takes the user's file) shows a `size` greater than 0, yet `data` is absent. `data` is the field that the experimental `io.modelcontextprotocol/files` extension uses for bytes carried in the call, and Claude leaves it out whenever a call does declare `upload`, so its absence there is normal. In the undeclared case, don't run the tool. Respond with error `-32021`.